**A colleague says every `thinking` block is private reasoning. Is that still true on Claude Opus 5.5?**

No. Claude Opus 5.5 also uses `thinking` blocks for progress updates, the short notes that Claude writes between tool calls. The progress updates feature is in beta, and these Claude API models return the notes as `thinking` blocks:

- Opus: `claude-opus-5-6`, `claude-opus-5-5`
- Sonnet: `claude-sonnet-5-6`, `claude-sonnet-5-5`
- Fable: `claude-fable-5-2`, `claude-fable-5-1`, `claude-fable-5`
- Mythos: `claude-mythos-5-2`, `claude-mythos-5-1`

Any model outside that list writes such notes as ordinary `text` blocks. On a listed model, a `thinking` block can therefore be either reasoning or a progress update. Claude Opus 5.6, Claude Sonnet 5.6 and Claude Sonnet 5.5 also keep shorter remarks as `text`.